**A classifier definition is not valid** is a title that the **Claude Approvals** check can show on a GitHub pull request. Claude Approvals reports who still has to approve. With this title, fix the classifier's definition in the same pull request. The same step applies to the title **This change breaks a policy file** where a policy file names the classifier. For either title, the refusal messages that explain the problem are under **Policy files in this change**.